Vision, the Claude feature for sending images as input, holds stable status on each of its seven supported platforms. The list is the Claude API, Claude Platform on AWS, Amazon Bedrock, Amazon Bedrock (bedrock-runtime), Claude Models on Google Cloud (Anthropic managed), Claude Models on Google Cloud (Google managed), and Microsoft Foundry. Stable status does not mean identical terms: both Bedrock platforms and the Google managed offering take base64 image sources only.